A contractor has ten minutes before a client demo of an iPhone app with embedded Zoom meetings. He merged changes last night and wants a fast way to tell whether the basics still hold.

The Meeting SDK iOS preflight runbook in the Zoom plugin for Claude gives three quick probes. First, init/auth succeeds before any join or start attempt. Second, the join/start flow completes once on the target platform without stale state. Third, the core media controls, which are audio, video and share, respond to expected events.

He can run them in that order on iOS: watch initialization and authentication succeed, go through one complete join or start and look for leftover state, then try audio, video and share. The runbook places its fast decision tree directly after the probes, which is where he can look if one fails.